**`agent_id` and `agent_version` on Bedrock List Sessions**

`agent_id` is an optional string query parameter of the beta List Sessions endpoint for Managed Agents on Amazon Bedrock (`GET /anthropic/v1/sessions`). It restricts the results to sessions created with that agent. Its companion, `agent_version`, is an int32 number that narrows the results to one version of the agent. `agent_version` only applies when `agent_id` is also set, so the two travel together whenever a version filter is wanted.

```http
GET /anthropic/v1/sessions?agent_id=agent_011CZkYpogX7uDKUyvBTophP&agent_version=1
```